An energy company's developer needs to migrate the service that screens employee prompts to Claude onto new hardware. Her plan is to shut it down and let the calls fail for an hour.

Inference hooks, the Claude Enterprise feature that sends prompts and tool calls to your AI security server for an allow or deny verdict, have a cleaner pause. Turn **Enforce verdicts** off on the Inference hooks settings page. Within about a minute, all checks stop and nothing more goes to the server. Requests already in flight complete under the old setting, so allow for that before shutting the server down.

The settings page stays available throughout, which makes this the switch to use while working on the server. Enforcement stays off until someone turns **Enforce verdicts** back on, so she should add that step to the end of the migration.